Tomás, the only IT person at an architecture studio, is connecting Claude Desktop to the studio's LLM gateway through Okta. He has copied a long Okta link ending in `/.well-known/openid-configuration` and is about to paste it in as the issuer.

That link is the **Metadata URI**, and Claude Desktop needs the issuer value instead. In the **Gateway SSO IdP (OIDC)** settings, reached through **Developer > Configure Third-Party Inference…**, Tomás enters:

- **Client ID**: the Okta client ID
- **Issuer URL**: `https://YOUR_ORG.okta.com`, or `https://YOUR_ORG.okta.com/oauth2/AUTH_SERVER_ID` for a custom Okta authorization server
- **Redirect port**: the port in the redirect URI that he registered in Okta, for example `53180`

If he is unsure which issuer applies, his copied link still helps. He can open the metadata URI in a browser and copy the `"issuer"` field from the JSON response.